**What `zoom` does for small click targets**

The member tool named `zoom`, part of the Claude API's `computer_toolset_20260801` computer use toolset, gives Claude a full-resolution view of one region of the screen. It addresses clicks that reach the correct area yet miss the element, so leave it enabled and implement it in your environment. Such misses usually have one of three causes: the target is very small, detail vanished when a 4K or larger source was downscaled, or resizing distorted the aspect ratio. Alongside `zoom`, capture at a lower DPI or crop to the relevant region, and keep the aspect ratio intact when resizing.